**Decision guide: should this CA be revoked on the wrong MCP tunnel?**

Correcting the domain or ID of a Claude Enterprise MCP tunnel install can leave its certificate authority (CA) listed on a different tunnel, the wrong tunnel. These questions decide what happens to that CA. For a research preview tunnel, they hold only on release 3.0.0 or later.

*Was another tunnel involved at all?* Involvement means that the install or an added host used that tunnel's ID or tokens, that setup ran for it, or that it lists the install's CA. When the answer is no, there are no fingerprints to compare and nothing to revoke on another tunnel.

*Which tunnel's page is open?* During this cleanup, a CA gets revoked on the wrong tunnel only. The CA on the correct tunnel is left alone.

*Does another install on the wrong tunnel share the CA?* Print the CA fingerprint of the corrected install, then of every install of the wrong tunnel. Include installs that are stopped, and use each install's own name in the commands.

| Result | Action on the wrong tunnel |
|---|---|
| Another install there prints the same fingerprint | Keep the CA |
| No other install there prints it | An Owner revokes the CA with the corrected install's fingerprint |

*What about tokens?* On the wrong tunnel's page, an Owner revokes the tokens that the corrected install and its added hosts used there. A token that one of the wrong tunnel's installs still uses is kept.

The checks matter because revocation takes effect at once. Any install still using a revoked CA fails its requests immediately, and it keeps failing until an Owner adds the CA again or the CA is replaced.